Planning to leave legacy Claude Sonnet 4.6, the team behind a logistics email-triage product wonders whether Claude Sonnet 5.6 is the only destination. The current Claude lineup has three other models:

- Claude Fable 5.2 costs $8 / $40 per million input / output tokens, has always-on adaptive thinking and a June 2026 knowledge cutoff.
- Claude Opus 5.6 costs $4 / $20, has always-on adaptive thinking and an October 2026 cutoff.
- Claude Haiku 5.5 starts from $0.10 / $0.50, has adaptive thinking and a June 2026 cutoff.

Adaptive thinking means that the model decides how much to think, steered by the effort parameter. All three have a 1M-token context window and a 128K max output on the synchronous Messages API, so those limits do not separate them. The team can compare on price and knowledge cutoff, treating Claude Haiku 5.5's figures as starting prices.